A coworking chain adds a newly linked organization to its daily security comparison. The developer expects a pile of unmatched results and wonders whether to hold each one for two weeks and then send it to a reviewer.

Neither step applies on that run. In the daily Security posture check on the Claude Compliance API, your first run for an organization is marked by the `evaluated_at` of its first 200 from the Security posture endpoint. Two mismatches are handled differently then: row 10 (the response shows an attestation with no matching stored Activity Feed activity) and row 11 (`status` `failed` with `current_value` `null`, and no stored `control_failed` attestation). For either, store the placeholder, a stand-in record kept apart from stored activities, immediately and with no review. On later runs, these rows require re-reading the feed and waiting 15 days.